The Compliance API for Claude could, as of December 11, 2026, delete projects in the new projects experience and delete their files. Deleting such a project had a side effect: its remote sessions were deleted as well, and that could affect chats that continued in those sessions. Export whatever you must keep before sending the delete request.